**Q: I always thought AWS credentials inside a pod came from 169.254.169.254. If I block that address, won't Claude apps gateway lose access to Bedrock?**

It won't when the gateway runs on Amazon EKS with IRSA, the mechanism that ties an IAM role to the pod's Kubernetes service account. The address `169.254.169.254` is the EC2 instance metadata service, and IRSA doesn't use it. The AWS SDK instead takes a projected service-account token and exchanges it with AWS STS.

You can therefore block the metadata service for the gateway pods with an egress NetworkPolicy. The condition is that IRSA is really set up: a pod on an EKS node without IRSA gets its credentials from instance metadata.